**Does an RBAC Group response embed full role objects?**

I expected the Claude API to give me each role's details nested inside the group. Is that how it works?

**Answer:** Not in the example response for Get RBAC Group, the Claude API endpoint that fetches one group by ID. There, roles show up in a field called `role_ids`, which is an array of role ID strings rather than nested objects. The sample ID carries the prefix `rbac_role_`:

```json
"role_ids": [
  "rbac_role_016J8xVtKpDq3Wy9ZmN2hR4s"
]
```

The example array has one entry. The endpoint, `GET /v1/organizations/rbac_groups/{rbac_group_id}`, is among the beta organization endpoints and can be used by Claude Enterprise organizations only.